# Annotated Terminal Session: `ant` with an AWS SSO Identity

Kenji's team reaches Claude through Claude Platform on AWS, and he already holds AWS credentials through SSO. He has Anthropic's `ant` CLI at 1.42.0 or later, the minimum for this platform, and no other Anthropic credentials set in his shell.

```sh
export AWS_PROFILE="<aws-profile>"
export AWS_REGION="<region>"
```

At this point `ant` isn't on AWS yet. `AWS_REGION` by itself selects nothing. The switch comes from the workspace ID, the `--aws-region` flag or an AWS API key.

```sh
export ANTHROPIC_AWS_WORKSPACE_ID="<workspace-id>"
ant auth status
```

Region plus workspace ID is the standard pair, and `--aws-region` with `--aws-workspace-id` is the flag version. Kenji reads the status output to confirm that AWS is the active credential, since other credentials can outrank these settings.

He never runs `ant auth login`. The browser login doesn't apply to Claude Platform on AWS, nor to Claude Models on Google Cloud (Anthropic managed); each has its own variables and flags.

```sh
ant models list
```

This request goes to the AWS gateway, signed with SigV4, the AWS request signature. The signing credentials are whatever the AWS default credential chain finds: `AWS_PROFILE`, SSO, environment keys or a role. A teammate who prefers an API key generated in the AWS Console sets `ANTHROPIC_AWS_API_KEY` or pipes the key to `--aws-api-key-stdin`.

Kenji records two limits before going on. `ant apply`, which syncs resource files from his repo, goes to the AWS gateway like every other command but needs a newer `ant` than 1.42.0. `ant beta:worker` doesn't read the AWS settings at all.